**Q: We already pay for Databricks. My understanding is that Prophecy DataGPT runs on what we have and doesn't need its own processing engine. Correct?**

That matches Prophecy's claim. Prophecy says its DataGPT plugin for Claude runs everything on the Snowflake, Databricks or BigQuery platform a company already owns, with no separate engine. Databricks is one of the three platforms it names, so a company using Snowflake or BigQuery is covered by the same statement. Prophecy lists this among the benefits for data teams and IT, alongside reviewing AI-built workflows that are backed by open code in Git.